**Q: I want my own long-running poller for a self-hosted environment. Should I call `.run()` or `.handle_item()`?**

Call `.run()`. In the Anthropic Python SDK, `client.beta.environments.work.worker(...)` composes the whole loop: poll, set up the workdir and download the session agent's skills, run the tools while heartbeating the work-item lease, force-stop on exit, and loop. `.run()` is the long-lived form for your own poller process:

```python
import asyncio, os
from anthropic import AsyncAnthropic

environment_key = os.environ["ANTHROPIC_ENVIRONMENT_KEY"]

async def main() -> None:
    async with AsyncAnthropic(auth_token=environment_key) as client:
        await client.beta.environments.work.worker(
            environment_id=os.environ["ANTHROPIC_ENVIRONMENT_ID"],
            environment_key=environment_key,
            workdir="/workspace",
        ).run()

asyncio.run(main())
```

`.handle_item()` is the per-item form, used by `sandbox_runner.py` in the claude-quickstarts Modal demo. It reads the `ANTHROPIC_*` env vars and services the one work item that something else already claimed.